**Worked example: Reading NBIM's Claude adoption figures**

Anthropic's financial services guide to building autonomous AI agents gives usage totals for the first year of Claude at Norwegian Bank Investment Management (NBIM), manager of Norway's sovereign wealth fund. NBIM's 700 users held more than 350,000 conversations and created more than 65,000 projects and more than 172,000 files, covering uses from investment analysis to HR support.

Dividing each total by 700 yields rough averages, which are calculated here and are not figures from the guide:

- 350,000 ÷ 700 = 500 conversations per user
- 65,000 ÷ 700 ≈ 93 projects per user
- 172,000 ÷ 700 ≈ 246 files per user

Because each total is a lower bound, so is each unrounded average, and an average says nothing about how use was spread among employees.

Several measures accompanied this activity. All staff had to take 30-minute training modules developed with Anthropic, and 20 volunteers formed an AI ambassador network that drove adoption across departments. Creating projects was something NBIM encouraged directly, along with sharing best practices, as part of its "learning by doing" approach. It also set clear principles for data confidentiality levels and security assessments so that AI tools could be used safely with sensitive financial data. The guide says CEO engagement proved critical, with leadership regularly asking "How have you used AI today?"

Adoption also reached beyond the workplace. According to the guide, the cultural change went far enough that employees use Claude at home for personal tasks, including helping their children with schoolwork.